**Q: We've been scoring prompt outputs for a while, some by hand and some with scripts, and we'd like to try having a model do the grading. Which of these approaches does Anthropic's evals course teach, and where?**

All three appear in Anthropic's prompt evaluations course, which is part of the anthropics/courses GitHub repository. Grading by people is lesson 2, on human-graded evals written with Anthropic's Workbench. Grading by code is lesson 3, "Writing simple code-graded evals". Grading by a model comes last and uses promptfoo: lesson 8 is "Model-graded evals with promptfoo" and lesson 9 is "Custom model-graded evals with promptfoo". Classification evals are taught twice, first in lesson 4, "Writing a classification eval", and again with promptfoo in lesson 6. Anthropic still recommends beginning with lesson 1, "Evaluations 101", since each lesson builds on earlier concepts.